The `stream` method on `client.messages` is how the Anthropic Ruby SDK streams a response from the Claude API. Streaming means that output is read as it arrives, before the whole message is finished. The SDK does not let `create` do this job through a flag: `client.messages.create(..., stream: true)` raises `ArgumentError`. In the code below, `client` is an Anthropic Ruby SDK client.

```ruby
# Streams the response
stream = client.messages.stream(
  model: :"claude-opus-5-6",
  max_tokens: 64000,
  messages: [{ role: "user", content: "Write a haiku" }]
)

# Raises ArgumentError:
# client.messages.create(..., stream: true)
```